The CLAUDE.md file of anthropics/claude-agent-sdk-python states that the repository's GitHub Actions workflow jobs that call Claude run with three protections. The first is an egress-firewall runner, which filters a job's outbound network traffic. The second is a network allow list of hosts those jobs may reach. The third is auto permission mode for steps that run the Claude Code action. Its instruction reads: "Keep them when you add or edit a workflow."